ZDR for Claude Code on Claude Enterprise is the zero data retention (ZDR) offering that covers Claude Code when it is used through Claude Enterprise. It applies once Anthropic has enabled it for the organization. The offering is separate from the Legacy ZDR arrangement for the Claude API, which is what covers Claude Code run with a Commercial organization's pay-as-you-go API keys.